A QA engineer has to write assertions for a tool that sorts Zoom developer questions, and she needs to know what comes back from one call and how to explain it.

The example router for the `zoom-general` skill, in the partner-built Zoom plugin of Anthropic's knowledge-work-plugins repository, exports `routeComplexQuery(query)`. It runs `detectSignals` to find keywords, `pickPrimarySkill` to choose the main skill, `buildChain` to add supporting skills, and `validateDecision` to collect warnings. It returns this object:

```ts
export interface RouteDecision {
  primarySkill: SkillId;
  chainedSkills: SkillId[];
  confidence: number;
  rationale: string[];
  needsClarification: string[];
  warnings: string[];
}
```

`SkillId` is the router's union of skill names. The `rationale` array always holds three strings: `primary=` followed by the chosen skill, `signals=` followed by the JSON of the detected signals, and `chained=` followed by the comma-joined chain, or `none` when the chain is empty. Her tests can check all three.